**Q: Is it true that the appscreens skill needs app captures as its starting point and can't work from anything else?**

That's not accurate. The appscreens skill, one of six in the AppScreens plugin in the Claude marketplace, accepts three kinds of starting material: real app captures, a repository brief or an existing project. It turns any of these into editable App Store and Google Play screenshots. Captures are one route, but a brief from your repository or a project you already have also works as input. The uses listed for the skill include screenshot creation, feature-release updates and reference-based redesigns, so it applies to updating or reworking screenshots as well as making new ones.